**Q: I set up in-app Google sign-in for Claude Models on Google Cloud (Anthropic managed) in Claude Desktop on 3P. I was going to hit Test connection before saving, like usual. Right?**

Not for this method. The **Test connection** button isn't able to check in-app Google sign-in, so you verify it by actually using it. Click **Apply Changes**, then **Save & Restart**. When the app comes back up, click **Sign in with Google Cloud** and finish the sign-in. Finally, send a message. If Claude replies, the connection works. The test button is meant for the other methods: gcloud sign-in, a credentials file or a helper script.